Two fields are enough to give a new Claude Managed Agents session a memory store, the public beta container of text files that outlives individual sessions. One is the resource `type`, with the value `"memory_store"`; the other is `memory_store_id`, whose value begins with `memstore_`. A developer may add `access` (default `"read_write"`) and `instructions`, or omit both. In Python the entry is passed in `resources` to `client.beta.sessions.create`, using an existing agent, environment and store:

```python
session = client.beta.sessions.create(
    agent=agent.id,
    environment_id=environment.id,
    resources=[
        {"type": "memory_store", "memory_store_id": store.id}
    ],
)
```